Two language-learning startups have merged, and an engineer must move saved tutoring conversations from one company's system to the other's. The stored records hold Claude Haiku 5.5's complete responses, and the plan is to send them back as history through the second company's separate, unlinked account.

One part of those records will not carry over. Thinking blocks, the portions of a response that come from the model's thinking, are tied to an account on Claude Haiku 5.5. They work only in the account that produced them, or in an account linked to it.

So the engineer first checks how the accounts relate. Continuing the conversations under the original account, or under one linked to it, keeps the thinking blocks usable. Under an unrelated account, the migration cannot rely on the stored thinking blocks from `claude-haiku-5-5`.